**Reading `Error: --json-schema is not a valid JSON Schema`**

If a scripted Claude Code command quits with this line, the schema it was given is at fault:

```text
Error: --json-schema is not a valid JSON Schema
```

The text that follows the message is the diagnostic from the schema validator. `claude` exits this way when the definition passed to `--json-schema`, the flag that pairs with `--output-format json` for structured output from `claude -p`, does not qualify as valid JSON Schema.